Firmware logs are all that a medical-device maker's debugging assistant ever reads. So its developer feels safe declaring the Claude Platform organization clear of health data, and drafts a note to the Anthropic account team saying so. The company has a Business Associate Agreement (BAA) with Anthropic, and it also has Legacy Zero Data Retention (ZDR).

That note should not be sent. For a company holding both a BAA and Legacy ZDR, Enterprise Frontier Safeguards (EFS, in beta) is used in a new organization. The company must not confirm that its current organization is free of protected health information (PHI). The warning applies to both channels: the Verification Portal, which is Anthropic's site for applying to programs, and the account team.

The developer deletes the draft, leaves the current organization unconfirmed, and plans for EFS in a new organization.